**Q: New to the Claude Enterprise Connectors API. Could someone paste a working curl for seeing what each role grants on a connector?**

This calls the List Connector RBAC Roles endpoint, which is in beta and available to Claude Enterprise organizations only:

```bash
curl https://api.anthropic.com/v1/organizations/connectors/$CONNECTOR_ID/rbac_roles \
    -H 'anthropic-version: 2026-10-21' \
    -H 'anthropic-beta: ce-connectors-2026-09-16' \
    -H "Authorization: Bearer $ANTHROPIC_API_KEY"
```

Set `$CONNECTOR_ID` to the Connector's ID, which starts with `mcpsrv_`. The key in `$ANTHROPIC_API_KEY` goes in as a bearer token and should be an Admin API key with `read:connectors` or `read:org_audit`, or a Compliance Access Key with `read:compliance_org_data` (accepted only while the Compliance API is enabled). Keep the `anthropic-beta` line, since dropping it produces a `404`.